Sofia leaves Claude Code running during long refactors and wrote a script that fires when a turn ends in failure. It prints JSON with a decision field and a terminal signal. The signal works, but the decision does nothing, and switching the exit status between 0, 1 and 2 doesn't help.

Her script is a hook on `StopFailure`, one of Claude Code's per-turn events and one that discards hook output. On events of this kind, Claude Code ignores the hook's JSON on any exit code. The exception is side-effect fields like `terminalSequence`, which still fire, and that explains why half of her output appears to work.

No exit code will make the decision field count on `StopFailure`. Sofia can keep `terminalSequence` in the JSON and drop the decision field, since Claude Code doesn't act on it for this event.